Revenue by Product/Segment and Revenue by Geography are two financial charts that the initiating-coverage skill's report template, in Anthropic's anthropics/financial-services repository, marks as critical. The product chart is a stacked area chart that shows mix shift and which products are driving growth. The geography chart is a stacked bar chart of revenue by region over time, with example regions of North America, Europe, Asia-Pacific and Rest of World.